A museum's audio-guide script generator already filters its Claude API token report to the right OpenTelemetry spans, yet the numbers still seem inflated. The developer wants to know what else could push them up.

Two mistakes can overcount. The first is adding the prompt cache attributes. `gen_ai.usage.input_tokens` already includes the tokens read from the prompt cache and the tokens written to it, so adding the cache attributes counts those tokens twice. She removes them from the sum.

The second is duplicate delivery. A span, which records one step of a trace, can arrive more than once, for example when a delivery is retried. If her observability platform doesn't remove duplicates, she keeps one record per combination of trace ID and span ID before summing `gen_ai.usage.input_tokens` and `gen_ai.usage.output_tokens`.